**Q: I found a skill called ci-review while browsing the Claude Security plugin's files. What is it for?**

It is the scan that the plugin's GitHub Action runs. The Claude Security plugin for Claude Code defines it in `plugins/claude-security/skills/ci-review/SKILL.md`, in the GitHub repository anthropics/claude-plugins-official. The frontmatter at the top of that file states the purpose and configures the skill:

```yaml
---
name: ci-review
description: "The scan that the plugin's GitHub Action runs."
disable-model-invocation: true
allowed-tools:
  - Read
  - Glob
  - Grep
---
```

Two settings stand out. The skill sets `disable-model-invocation: true`, and its list of allowed tools has three entries: Read, Glob and Grep.